**The `deploy` example skill in Claude Code**

`deploy` is an example of a Claude Code skill made of task content, meaning step-by-step instructions for one action. Its frontmatter sets four fields: `name`, `description`, `context: fork` (run in its own subagent context) and `disable-model-invocation: true` (Claude can't trigger it automatically). Three numbered steps make up the body.

```yaml
---
name: deploy
description: Deploy the application to production
context: fork
disable-model-invocation: true
---

Deploy the application:
1. Run the test suite
2. Build the application
3. Push to the deployment target
```